Settings > Usage in Claude Desktop began showing the spend limit in v18.35363.2 (2026-12-04), a change for third-party deployments. The limit appeared for people who sign in to a Claude apps gateway that reports one. The page also had a "This month" range and, where cost estimates are on, a total.